A bootcamp instructor wants to show her class what it looks like when an assistant hands a coding decision back to the learner. She needs a concrete sample.

The README of Anthropic's learning-output-style plugin supplies an illustrative exchange. In it, Claude says it has set up the authentication middleware and calls session timeout behavior "a security vs. UX trade-off": should sessions auto-extend on activity, or have a hard timeout? Claude then asks the user to implement the `handleSessionTimeout()` function in `auth/middleware.ts` to define the timeout behavior.

It adds guidance: "auto-extending improves UX but may leave sessions open longer; hard timeouts are more secure but might frustrate active users." The user responds by writing 5-10 lines implementing the preferred approach. The example is made up, and it shows Claude naming the location, stating the choice and explaining the trade-off.